A community theater's box-office assistant has discussed seating preferences with a patron for several turns on `claude-sonnet-5-5`. Now it needs to check availability and hold seats with tools, and the developer doesn't want to hand-write the loop of tool calls or abandon the chat so far.

The chat already lives in an SDK helper for message threads, the beta feature that keeps a conversation on the server so each turn sends only new messages. The SDK's beta tool runner can run on that same helper:

```python
runner = thread.tool_runner()
```

TypeScript and Java use `thread.toolRunner()`, C# `thread.ToolRunner(tools)`, Go `thread.NewToolRunner(tools)`, PHP `$thread->toolRunner()`, and Ruby `thread.tool_runner`.

Plan the seat tools from the start. Once a thread has a response, the helper refuses a turn that changes `tools` or `system`.